A vinyl record shop's inventory script has a single Python helper that builds the picture part of each Claude request. It fills in the same keys for every album cover, whether the cover was photographed in the shop or is already hosted online.

The helper needs two branches, because the Claude API's two image source forms have different fields. A base64 source has three: `type` set to `"base64"`, `media_type` such as `"image/png"`, and `data`, which holds the encoded string. A URL source has two: `type` set to `"url"`, and `url`.

```python
shop_photo = {"type": "image", "source": {
    "type": "base64", "media_type": "image/png", "data": image_data}}

hosted_cover = {"type": "image", "source": {
    "type": "url", "url": "https://example.com/image.png"}}
```

Either block goes into the user message's `content` list beside a `{"type": "text", "text": ...}` block and is sent through `client.messages.create`, for example with `model="claude-opus-5-6"`.